A social media coordinator and a proposal writer at the same company are arguing. He says her posts are off-brand because they are loose and lively; she says his proposals are stiff. The guideline-generation skill in Tribe AI's Brand Voice plugin for Claude Cowork separates two ideas that they are mixing up, in a part of the guidelines called Voice Constants vs. Tone Flexes.

Voice means personality, values and the "We Are / We Are Not" table, which pairs each brand attribute with its counter. Voice stays constant across all content. Tone means formality, energy and technical depth, and it flexes by context.

Under this split, a post and a proposal can differ in formality and still share one voice. The skill has Claude clarify in the guideline document what stays fixed and what adapts.